**Q: I've been burned before by an update that quietly wiped records. When a Caffeine app gets changed, is there any protection against that?**

Caffeine's listing in the Claude marketplace claims there is. It says "every upgrade is checked so a change can't silently lose your data." Caffeine is the AI app builder that deploys apps onto the Internet Computer (ICP), and the upgrade check is one of the properties it attributes to apps hosted there. The listing describes the overall result as "tamperproof serverless software with safe upgrades and no vendor lock-in," adding that "your software and data stay yours." These are Caffeine's statements about its own product.